**What exactly trips the "unexpected editor" rule for attestations?**

*Does clearing count? And what about an actor that isn't a user at all?*

Clearing counts. The sample Security posture rule alerts when an attestation is recorded, changed, saved again, or cleared by someone who is not on your list of people who manage attestations. It reads Claude Compliance API Activity Feed activities stored in your security information and event management (SIEM) system:

```sql
type == "org_security_control_attestation_updated"
AND actor.type != "system_actor"
AND NOT (actor.type == "user_actor" AND actor.user_id IN allowed_user_ids)
```

Here `allowed_user_ids` is your own list of `user_id` values, kept in the SIEM. Only two kinds of actor stay quiet: a `user_actor` on that list, and a `system_actor`, which makes automatic changes. Any other actor fires the rule.